A logistics company plans a tool that describes photos of damaged pallets. The company has not yet picked a cloud, and the lead developer needs to know where Claude can take pictures as input.

Vision, Claude's ability to analyze images sent in a request, has stable status on each of these platforms:

- Claude API
- Amazon Bedrock
- Amazon Bedrock (bedrock-runtime)
- Claude Platform on AWS
- Claude Models on Google Cloud (Anthropic managed)
- Claude Models on Google Cloud (Google managed)
- Microsoft Foundry

Any of the seven can host the pallet tool, but three come with conditions. Both Amazon Bedrock options and the Google managed offering take only base64-encoded images and have lower request size limits. The two Bedrock options also cap each image at 5 MB, base64-encoded. The developer should weigh those conditions against typical pallet photo sizes.